**Managing RBAC group membership with the Anthropic TypeScript SDK: does the group ID always go first?**

Only for listing and adding. On `client.organization.rbacGroups.members`, which handles the members of an RBAC (role-based access control) group, `remove` takes the user ID as its first argument instead.

```ts
await client.organization.rbacGroups.members.list(rbacGroupID, { ...params });
await client.organization.rbacGroups.members.add(rbacGroupID, { ...params });
await client.organization.rbacGroups.members.remove(userID, { ...params });
```

`list` sends GET /v1/organizations/rbac_groups/{rbac_group_id}/members and returns an `RBACGroupMembersPageCursor`. `add` sends a POST to that same path and returns an `RBACGroupMember`. `remove` sends DELETE /v1/organizations/rbac_groups/{rbac_group_id}/members/{user_id} and returns a `DeletedRBACGroupMember`.